**Q: So when Claude runs the earnings-analysis skill from Anthropic's earnings-reviewer plugin, where is it supposed to dig up the press release, and does it just skim the headline?**

The skill's workflow says the release is usually on the company's investor relations (IR) site under "Press Releases" or "News," as a PDF or HTML page. Suggested search patterns include "[Company name] latest earnings" and "[Company name] Q[X] [Year] earnings results". A headline is not enough: Claude is told to read the actual document, both to confirm the quarter and to get the reported numbers. It also has to check that the date on the release matches the one found in Step 1, where the latest quarter was identified. That date should fall within the last 1-3 months.